The ib-check-deck skill, Anthropic's investment banking presentation checker in the Pitch Agent plugin, warns Claude not to skip visual verification of a deck. Its reasoning is that extracted slide text leaves certain problems invisible: overlaps, overflow and contrast issues do not show up there. The skill adds a specific case, saying that "a chart with no source citation looks the same as a properly sourced one in the text dump."